**Supplying the API key, client and model for generating test data**

Before Claude can generate any test cases, the Python code needs an API key, a client and a model name. In Anthropic's synthetic test data notebook (Claude Cookbook, August 16, 2024), the key can sit in a `.env` file as `ANTHROPIC_API_KEY`, and when that file exists, `load_dotenv()` from `python-dotenv` picks it up. The packages come from `%pip install -q anthropic IPython python-dotenv`, and two constants, `CLIENT` and `MODEL_NAME`, complete the setup:

```python
import anthropic
from dotenv import load_dotenv

load_dotenv()
CLIENT = anthropic.Anthropic()
MODEL_NAME = "claude-sonnet-5-5"
```